Yesterday the Claude CLI found your Developer API key, and today, in a newly opened shell, the variable it reads is unset. That outcome is expected when the key was set for a single session. Coverage of all new shells is configured separately, as is Windows. The session-only bash command, which supplies the key to both the SDK and the CLI, is:

```bash
export ANTHROPIC_API_KEY="sk-ant-..."
```